**Questions and answers: when eval-audit-and-sweep has Claude ask, reorder or warn**

Anthropic's eval-audit-and-sweep skill, found in the anthropics/cwc-workshops repository, guides Claude through an audit of an existing LLM eval (Phase 1) and a sweep of that eval across models and parameters (Phase 2). Several of its instructions deal with situations where going straight ahead would be a mistake.

**What must Claude find before doing anything else?**
Step one is to locate the eval, which means identifying three parts. These are the golden set of reference examples, the judge or scoring function that grades outputs, and the entrypoint that executes one full pass.

**What if the user never said where the eval is?**
Claude asks. The skill tells it to do so whenever the user has not pointed at a specific directory.

**What if the user wants both an audit and a sweep?**
The audit comes first. The skill's stated reason is that sweeping a broken eval yields misleading numbers.

**What if it is unclear which phase the user means?**
An ambiguous request is handled the same way, with Phase 1 run first.

**What if the user can call only one model?**
Before a sweep starts, Claude checks which models the user has API access to. When fewer than two models survive that check, Claude is to tell the user ahead of the launch. The result of such a sweep is limited to a ranking of parameter settings inside a single model, so the question "which model" stays unanswered.